"What career is good for me?" was Elena's entire first message, and the reply could have been written for anyone. She studies music education and tutors on weekends, but the AI knew neither fact.

Claude Academy's "AI in career planning" lesson, part of AI Fluency for Students, describes how to set up a career exploration conversation with Claude or another AI. The student shares their academic background (or reuses their document from lesson 1 of the course) and any work experience. They explain that they are exploring career options and want help researching and reflecting. They also emphasize that they want to discover what is right for them, not have the AI decide.

Elena's better opening could be:

```
I study music education and tutor on weekends. I'm exploring
career options and want help researching and reflecting. I want
to discover what's right for me, so please don't decide for me.
```